For a birdwatching app, sighting exports live in Google Cloud Storage. The developer sketches a helper service that would fetch Google access tokens for Claude, and starts listing every Google address involved in the sign-in.

Neither step is needed with the `gcp_service_account_key` credential type in the Claude Tag API (beta, Claude Enterprise organizations only). Claude Tag obtains the access token from Google and adds it to Claude's request. The Bundle credential's `allowed_hosts` should hold the hosts of the Google APIs that Claude calls, which for these exports is one entry:

```json
{"allowed_hosts": ["storage.googleapis.com"]}
```

Google's token host doesn't have to be on the list. The `auth` object still needs the service account's key file text in `key` and the OAuth scopes in `scope`.